A substitute covering a physics class needs the teacher's plan to match the handouts on the desks. A plan that mentions an organizer the students don't have would cost her time.

Anthropic's `k12-lesson-differentiation` skill addresses this in the "Worksheet tasks" row of the science teacher plan. It tells Claude to write that row last, reading each tier's final worksheet top to bottom and naming every printed task in order. The list covers investigation and CER (Claim, Evidence, Reasoning) tasks with their printed scaffolds, as in "Observation sheet (structured), CER paragraph (frame)". It also covers tier-only add-ons by their printed heading, the exit ticket, the "If you finish early" anchor task and the Reflect prompt.

Claude must list items without restating their text, name nothing unprinted (no "on request" supports, no planned organizer that the worksheet dropped), and never copy another tier's cell.